`request_id` is an attribute on the `agent.stream` span that the Claude for M365 add-in emits for each main-conversation model call. Despite its name, it does not hold the `request-id` response header. Its value is the `id` field of the message that the provider returned for the call. A failed call has no `request_id` on its span. The span goes to a custom OpenTelemetry collector, which Claude Enterprise organizations can configure, as can direct-provider deployments on Amazon Bedrock, Google Cloud Vertex AI, Microsoft Foundry, or an LLM gateway.